**Q: Ruby SDK 1.67.0: any difference left between `client.beta.files` and `client.files` responses?**

Their shapes now match. As of Anthropic's Ruby SDK 1.67.0 (August 27, 2026), `client.beta.files` stopped sending the `files-api-2025-04-14` beta header and began returning the same shapes as `client.files`. The change landed in these versions:

- Python 1.2.0
- TypeScript 0.122.0
- Go 1.68.0
- Java 2.59.0
- Ruby 1.67.0
- C# 12.44.0

One exception applies. A request that still sends `files-api-2025-04-14` keeps receiving the beta shapes. If you see the older shapes after upgrading, check whether your own code adds that header to Files API requests.